**Q: Claude API: how do I fetch, edit and retire a single service account?**

Three Organization endpoints do this, each keyed by the service account's ID:

```
GET  /v1/organizations/service_accounts/{service_account_id}
POST /v1/organizations/service_accounts/{service_account_id}
POST /v1/organizations/service_accounts/{service_account_id}/archive
```

The `GET` call (Get Service Account) retrieves the account. A `POST` to the same path (Update Service Account) changes it. To retire one, send a `POST` to the `/archive` subpath, which is the Archive Service Account operation.

All three calls need an OAuth access token carrying the `org:admin` scope, obtained from `ant auth login --scope org:admin` or from a workload identity federation rule. None of the three accepts an Admin API key.